Levan is the finance manager of a wine exporter that banks with more than one institution in Georgia. Before a meeting with the directors, he needs a few answers about the company's accounts and would like to get them by asking Claude directly.

For this he can use Waybill.ge, a plugin listed in the Claude marketplace that connects Claude to a company's financial systems in Georgia. Its listing names three banks: Bank of Georgia, TBC Bank and ProCredit Bank. Users can ask Claude questions about their accounts at these banks in plain language, and the listing describes those questions as read-only, meaning that they retrieve information without altering the accounts. If the exporter's accounts are at any of the three, Levan can ask about them and take the answers into his meeting.